**Memory notes in a project merge**

**Merge into existing** in Claude Desktop on third-party (3P) copies the imported duplicate's memory notes into your existing project. New tasks and scheduled tasks start using the copied notes right away. When both projects hold a note with an identical file name, the existing project's note is kept. In version 20.12914.0 or later, the duplicate's conflicting note is brought over as well, under a new name such as `contact-2.md`. No notes are copied on versions before 6.6395.0 or when the disk is nearly full.